**Q: I keep seeing "Windsor.ai for Search Ads" in the Claude marketplace. What is it, and who made it?**

Windsor.ai for Search Ads is a plugin in the Claude marketplace that lets you report on and manage search ads from inside Claude, working through Windsor.ai. It covers three ad platforms: Google Ads, Microsoft Ads (Bing Ads) and Yahoo! JAPAN Ads. The maker is Windsor.ai itself, and the listing places the plugin in two categories, Marketing and APIs. Its developer tier is shown as "Verified." According to the marketplace, verified plugins come from developers whose identity Anthropic has verified, so the label tells you that Anthropic has confirmed who the developer is.